**Do I need some special timer feature in the API before Claude can know how long a task has been running?**

No, the Messages API alone is enough. The Claude Cookbook recipe "Multi-agent teams under latency pressure and budgets" (Python, defaulting to `claude-fable-5-1`) starts one shared team clock when the task starts. Before every API call for any agent, lead or helper, the code appends a short line to the end of the newest user message:

```
[elapsed 252s]
```

On an agent's first turn the newest user message is the task prompt. On later turns it is the tool results. Every agent on the team therefore reads the same running clock before each turn, and the recipe does this without breaking prompt caching.